The `target` field of a Plugin installation setting, returned by List Plugin Installation Settings in the Claude Enterprise Plugins API, says whose setting it is. It takes one of two object shapes. With `type: "organization"`, the target is every member of the organization, and the item is the Plugin's own organization-wide setting. With `type: "rbac_group"`, the item is one RBAC Group's own setting, and `rbac_group_id` gives that group's ID.

```json
"target": {
  "type": "organization"
}
```